`ANTHROPIC_ADMIN_KEY` holds the Console Admin API key when testing access to the beta Safety Cases API on Claude Platform. The test is a list call, shown here in the Python SDK:

```python
import os
import anthropic

client = anthropic.Anthropic(api_key=os.environ["ANTHROPIC_ADMIN_KEY"])

cases = client.beta.compliance.review.cases.list(
    order_by="updated_at",
    order="asc",
    limit=100,
)
```

Status 200 proves the key can list Safety Cases, whether or not any exist. A 401, 403, or 404 means it cannot: confirm the key was sent in full, then create a fresh key and repeat. If the fresh key gets 403 or 404, the organization does not have the API available.